Serving outside users with a product built on Claude is compatible with applying, so a software company need not rule itself out for that reason. Passing the feature along to customers is a different matter and needs Anthropic's approval. Absent that approval, the organization keeps it to its own internal use, which is the standing limit on Enterprise Frontier Safeguards (EFS), a beta offering.